**Porting prompt handling from Java to Go. Java's `BetaMcp.mcpMessages(messages)` took the lot, so what's the Go version?**

Go's version is `mcp.ToMessage(message)`, and it takes a single message, so call it once for each message in the prompt. Both are client-side helpers in the Anthropic SDKs that convert Model Context Protocol (MCP) prompt messages to Claude API message format.

The SDKs split into two groups. TypeScript `mcpMessages(messages)`, C# `BetaMcp.Messages(messages)` and Java `BetaMcp.mcpMessages(messages)` take `messages`. Python `mcp_message(message)`, Go `mcp.ToMessage(message)`, PHP `BetaMcp::message($message)` and Ruby `Anthropic::Mcp.message(message)` take one `message`.

Python shows the per-message pattern:

```python
from anthropic.lib.tools.mcp import mcp_message

prompt = await mcp_client.get_prompt(name="my-prompt")
response = await client.beta.messages.create(
    model="claude-opus-5-6",
    max_tokens=1024,
    messages=[mcp_message(message) for message in prompt.messages],
)
```